Claude Code, as Anthropic describes it on the page for the webinar "Claude Code in an Hour: A Developer's Intro", lets developers delegate real coding work directly from the terminal. The work named there includes exploring codebases, writing and running tests, fixing bugs and committing code. Anthropic says that the developer stays in control at every step while Claude Code does these tasks.